The `model` field of an enabled `advisor` setting in Claude Managed Agents (beta) cannot name just any model. It has to reach a minimum capability level, and it has to be at least as capable as the model the agent runs on. A pair of equally capable models is accepted. The set of valid agent and advisor combinations is the one in the model compatibility table for the advisor tool. Amazon Bedrock does not provide advisor models.